**Measuring run-to-run variation before editing review rules**

Identical code review evals in Claude Code don't always produce identical numbers, so it helps to know the size of the natural spread before judging a rule. The way to see it is to complete two runs while `REVIEW.md` is still untouched and compare their results. Claude shows the number of reviews and the cost limit ahead of each one, and your total can exceed that limit. Both runs come from `/eval-builder`, the public beta command that tests `/code-review` on your past pull requests.